**Practice problems: predict the outcome**

Every problem concerns a self-hosted environment in Claude Managed Agents, where a worker on your infrastructure executes the agent's tools. Decide what happens before reading the answer.

**1.** `ANTHROPIC_ENVIRONMENT_KEY` holds one key, and the `ant` CLI command `ant beta:worker poll` is started with `--environment-key` set to another. No `--environment-id` is given.

*Answer.* The key from the flag is used, since `--environment-key` overrides the env var. The environment ID falls back to `ANTHROPIC_ENVIRONMENT_ID`.

**2.** A session attaches a memory store named `notes`, and the only worker is the `ant` CLI worker.

*Answer.* The session runs anyway. The CLI worker does not mount memory stores, so the agent finds nothing at `/mnt/memory/notes/`, and nothing syncs back.

**3.** An image has bash at `/usr/local/bin/bash`, which is on `PATH`, and nothing at `/bin/bash`. It hosts a Go SDK worker. It also lacks `unzip`.

*Answer.* The image misses a requirement. The SDK helpers need bash at exactly `/bin/bash`, and `PATH` is not consulted for it. The absent `unzip` is harmless for Go and for Python, which extract archives with their standard libraries. A TypeScript worker would need `unzip` and `tar` on `PATH`, plus Node.js 22+.

**4.** An SDK worker's `AgentToolContext`, which confines file tools, has `/workspace` as its working directory, and `/opt/data` is not in `allowed_roots`. The agent tries the `grep` tool on `/opt/data`, then searches the same directory through `bash`.

*Answer.* The `grep` tool is kept out, as `read`, `write`, `edit` and `glob` would be. The confinement does not constrain `bash`. To admit the file tools, add `/opt/data` to `allowed_roots` (`allowedRoots` / `AllowedRoots`). Passing the old `unrestricted_paths` option raises.